An open-source maintainer habitually stages everything at once. After a vulnerability scan, he worries that his next commit will publish a list of his project's unfixed flaws.

The Claude Security plugin for Claude Code guards against that. Its report directory, `CLAUDE-SECURITY-<timestamp>/`, carries its own `.gitignore`, so a stray `git add` never sweeps a report or a suggested patch into a commit. The report stays searchable where it sits.

There is little clutter either: the run's working files are removed once the report is written, so the directory holds only what he reads.

If he later decides that the report belongs in the project's history, he deletes that one `.gitignore` and commits the report like any other file.